**Q: My evaluation run for Anthropic's Text-to-SQL cookbook finished, which was a relief. How do I actually look at what came out of it?**

Use Promptfoo's `view` command. The evaluation instructions for the Text-to-SQL with Claude cookbook, in Anthropic's claude-cookbooks GitHub repository, say that after the evaluation has run you can view the results with:

```
npx promptfoo@latest view
```

This step comes after the evaluation command, which is run from the cookbook's `evaluation` directory and also names a CSV file for its output:

```
npx promptfoo@latest eval -c promptfooconfig.yaml --output ../data/results.csv
```

When you look through the results, keep in mind that the evaluation was designed to be moderately challenging, so not every test will pass out of the box.